While a meal planning app compares grocery prices across stores, which takes minutes, the home cook asks whether lentils can replace the beef. The developer had assumed that a new question would force the price job to be cancelled and restarted.

Nothing needs cancelling. The app uses async tools on the Claude Messages API, so the price call was answered right away with a `tool_result` whose `status` is `"running"`. If Claude has ended its turn and no result is ready, the app sends the cook's message as usual. The call stays running, and Claude can answer the lentil question in the meantime.

Keep the call and all its results in `messages` while it runs, and keep the tool's definition in every later request. When the prices arrive, send them as a late result: another `tool_result` with the same `tool_use_id`.